**Q: Can a model do more in detection engineering than draft the occasional rule for a human to finish?**

Anthropic says it can. Its post "Preparing your security program for AI-accelerated offense" recommends letting models drive the "detection flywheel", a process with four activities: ingesting threat intelligence, generating candidate detections, hunting for matches, and tuning what fires. According to the post, all four are now within reach of frontier models, which can run the process end-to-end. Drafting a candidate detection is therefore only one of the steps Anthropic suggests handing over. The recommendation is among the post's ideas for shortening incident response time.